**Continuing a Claude Agent SDK conversation after a restart**

A conversation that has to survive a process restart relies on a transcript saved to the local filesystem. Anthropic's servers do not hold that transcript, which means durability covers restarts on one machine and does not extend to a different machine. In Python, each run ends with a `ResultMessage` event whose `session_id` attribute identifies the session. Save that ID and hand it to the later run through the `resume` option, written as `ClaudeAgentOptions(resume=session_id, ...)`.